Aisha administers Claude for a company whose mobile group misses having Claude build and launch their app on simulated iPhones. She won't drop the company-wide confinement of shell commands, and she needs a way to have both.

The setting for this is `allowMobileSimulatorToolsOutsideSandbox`. On Claude Desktop v5.1231.0 or later, managed settings containing both `sandbox.enabled: true` and `sandbox.allowUnsandboxedCommands: false` turn off Claude's iOS Simulator tools in Claude Code Desktop (public beta, macOS). Setting `allowMobileSimulatorToolsOutsideSandbox` to `true` brings the tools back while the sandbox stays required. Aisha adds it in each place where she set both `sandbox` keys, because the desktop app checks claude.ai (server-managed settings) and the Mac separately.

She should weigh the warning first: build scripts and apps that Claude runs with the simulator tools run on the Mac outside the sandbox.